# How to set up Claude Code for agent teams and parallel sessions

This guide configures where agent team teammates appear and how messages from your other sessions are treated.

**Step 1: choose a display mode.** The `teammateMode` string has four values.

* `"in-process"` keeps teammates inside your main terminal pane. This is the default.
* `"auto"` opens split panes when you are inside tmux, or inside iTerm2 with either `it2` on your `PATH` or tmux installed. Everywhere else it falls back to in-process.
* `"tmux"` gives split panes on macOS, Linux, or WSL, using tmux or iTerm2 according to what Claude Code detects from your terminal.
* `"iterm2"` uses native iTerm2 split panes through the `it2` CLI.

**Step 2: decide about incoming messages.** Setting `crossSessionInbound` to `"hold"` makes Claude Code show a notice for a message from another session without delivering it to Claude.

**Step 3: save both keys.** This example uses the user file, `~/.claude/settings.json`:

```json
{
  "teammateMode": "auto",
  "crossSessionInbound": "hold"
}
```

`teammateMode` is equally valid in project, local, or managed settings.

**Step 4: check for a leftover value.** Older versions of Claude Code stored the display mode in `~/.claude.json`, and a value remaining there is still read. Look in that file if teammates appear somewhere you did not expect.

**Step 5: override when needed.** To try a different layout once, start Claude Code with the `--teammate-mode` flag. It takes precedence over the key for that session only.